An estimator heading into another round of negotiation has to know how much room remains, and a manager has to know the real worth of the job. Both depend on seeing the margin line move. So when a quoted price falls and the scope stays the same, the change record for that revision names it as a margin move, gives the old and new figures, and avoids implying a cost change. The Claude for Manufacturing plugin sets this rule in its `quote-build` skill.